**Which Claude models work with the SDK browser and computer toolsets?**

*We're choosing a model for a browser agent. Which IDs are supported? Is a Haiku model among them?*

One is: `claude-haiku-5-5`. For browser use and computer use through the beta toolsets in the Anthropic Python and TypeScript SDKs, these models are listed as supported:

- Fable: `claude-fable-5-2`, `claude-fable-5-1`, `claude-fable-5`
- Mythos: `claude-mythos-5-2`, `claude-mythos-5-1`, `claude-mythos-5`
- Opus: `claude-opus-5-6`, `claude-opus-5-5`, `claude-opus-5`, `claude-opus-4-8`
- Sonnet: `claude-sonnet-5-6`, `claude-sonnet-5-5`, `claude-sonnet-5`
- Haiku: `claude-haiku-5-5`

That makes fourteen model IDs in total. Set your choice as the `model` value when you create the SDK's tool runner, for example `model="claude-opus-5-6"` in Python. If your existing code names a model, check it against this list before adding a toolset.